**Avoiding a mix-up between the old and new zero retention offerings**

An engineer who sees that some Claude API feature "supports ZDR" could wrongly attach that claim to the newer arrangement. Location settles the meaning. Outside one specific guide, Anthropic's documentation means Legacy ZDR (legacy zero data retention) whenever it says "ZDR". The exception is the guide for Enterprise Frontier Safeguards, the arrangement known as EFS ZDR. This convention holds while EFS ZDR, still a beta offering, rolls out.